Claude Platform's "Model deprecations" page, found at https://platform.claude.com/docs/en/about-claude/model-deprecations, is where retirement commitments are recorded. Its coverage extends to every Claude model, so it is not limited to one family such as Fable. A retirement commitment concerns when a model may be retired. Claude Fable 5, released June 9, 2026, gives an example of the form: its retirement will come not sooner than June 9, 2027. The same page also carries each model's lifecycle status.